A developer at a legal-research startup has an agent that summarizes long online reports. The summaries cover the opening chapters and miss the conclusions at the bottom of the page. Her workaround is a script that downloads each page, chops it into pieces and feeds them in as separate prompts.

Her agent is built on the Claude Agent SDK for TypeScript, whose built-in WebFetch tool reads web pages. Version 0.3.290 of the SDK added an optional `offset` field to the WebFetch tool input for reading on through long pages. A later WebFetch call can set `offset` to continue further into the same page, which is the job her chopping script was doing. The field is optional, so WebFetch calls that leave it out remain valid. To have it available, she needs SDK version 0.3.290 or later.